**Asked to list files, the agent just sits there**

During a demo for a photo-archive project, a developer creates a blank agent in the browser, starts a session, and asks it to list a folder's contents. The tool call appears, and then nothing follows.

On a self-hosted Claude Managed Agents server, a blank agent's built-in tools, such as `bash`, run on a worker, which polls an environment and runs the tool calls. When no worker is polling the session's environment, the first tool call waits until a worker runs it.

So, when clicking **Start session** in the server's console, select an environment that a worker is polling. An administrator can confirm this on the environment's **Workers** tab. It is also worth looking at the tool call's card: if it shows **Approve** and **Deny**, the call is waiting for the user.